**How to check eval coverage before a merge in the single-agent-loop-kit**

These checks come first in step 2, "Merge two subagents", of Anthropic's single-agent-loop-kit, a reference implementation for moving a multi-agent system toward one agent loop. The step's instructions are addressed to Claude, and nothing is edited until the checks are done.

1. **Confirm the pair.** The row's verdict should be `merge:<other>`. That verdict describes two subagents that read the same data, run together in most traces, or chain on each other's output. Take a single pair, because the step merges one at a time.

2. **List the chains.** Run the coverage script for both agents in the pair:

   ```bash
   python3 <skill folder>/scripts/chain_coverage.py <traces file> .claude/hillclimb/<flow> baseline --exclude <router> --agent <name>
   ```

3. **Match each chain to a task.** Every chain the script lists needs a baseline task, meaning a task in the eval of the unchanged system, that runs the whole chain and grades its end.

4. **Read the break map.** Open the "Break map" in `PLAN.md` and find the rows that this kind of change can cause.

5. **Stop if something is uncovered.** When a chain or a break that the change touches has no task, Claude is told to stop and say so.

The two kinds of gap are handled differently. A chain must have its task before the change is made. A gap in the break map is the person's call, as "No change without a task on its chains" in `SKILL.md` says. The kit gives its reason in one sentence: "A change measured on an eval that cannot see its chains has not been measured."